# How to prepare Azure for an API-key pilot of Claude Desktop on 3P with Microsoft Foundry

These steps suit a proof of concept or a single team running Claude Desktop on 3P (third-party) against Claude models on Microsoft Foundry. An API key is the simplest way to begin. It is also one shared, long-lived secret that is distributed in the managed profile, so users are not identified individually.

You do the Azure work once per Azure subscription, and you need permission to create resources. Permission to register an application in Microsoft Entra ID is needed only for in-app sign-in, which this pilot does not use.

1. **Create the resource.** In the Azure portal, create a Microsoft Foundry resource in your subscription and write down its resource name. The app derives the endpoint from that name:

   ```
   <resource-name>.services.ai.azure.com
   ```

   Keep the name even if the app will reach Microsoft Foundry through a gateway or proxy that you operate, because it is still required in that arrangement.

2. **Deploy the models.** Open the Microsoft Foundry portal for the resource and deploy the Claude models you plan to serve. Note each deployment name. The `inferenceModels` configuration key lists these names.

3. **Copy the key.** With the **New Foundry** toggle on, go to **Build > Models** in the Microsoft Foundry portal. Open your Claude deployment, and from the **Details** tab copy the **Key**.

4. **Distribute it.** Put the key in the managed configuration as `inferenceFoundryApiKey`.

At the end you hold three things for the app's configuration: the resource name, the deployment names and the key.